**Product Pricing for Etsy: an overview**

Product Pricing for Etsy is a plugin for Etsy sellers that is listed in the Claude marketplace. According to its listing, it gives a seller three pieces of information: every Etsy fee that applies in the seller's country, the amount left for the seller, and the price needed to reach the profit the seller wants.

Beyond those core figures, the plugin can check two things that affect an order's profit, namely free shipping and Offsite Ads. A seller can also connect their Etsy shop, in which case the plugin uses the prices of the seller's own listings.

The plugin has two kinds of parts. One is Makebox, which connects to mcp.makebox.ai. The other is a set of five skills, each described by the job it does and the seller questions it is meant for:

- calculate-etsy-fees
- explain-etsy-bill
- free-shipping-price
- offsite-ads-check
- price-for-target-profit

The last of these, price-for-target-profit, matches the third piece of information that the listing promises. It works out the Etsy price required to earn a chosen profit or margin once all fees and costs are accounted for. Its description says to use it when a seller asks what to charge, how to price an item, what the minimum price is, or where break-even falls on Etsy.